A plant buyer announces her vendor choice and mentions a date for it that differs from the date the session shows. She wants to know which date ends up on file.

In Anthropic's claude-for-manufacturing plugin, the `supplier-quote-request` skill writes a selection record for each buyer decision on supplier bids. Its required `decided_at` field is a timestamp with time zone, and it marks when the buyer stated the decision in the conversation. The ordinary form, from the supplier-bid contract's sample data, looks like this:

```yaml
decided_at: 2026-10-27T10:05:00-04:00
```

Her case is the exception that the contract spells out. Where the buyer gives a date that the session clock disagrees with, the record uses the buyer's date, with the time marked not known. Her stated date goes on the record, and no time of day is claimed for it.